**Briefing: Reported Results from Newfront's Use of Claude**

This briefing collects the figures that Anthropic's customer case study reports for Newfront, an insurance platform that uses Claude. The case study does not name the Claude model version involved.

**Twelve of twenty test questions.** Gordon Wintrob, Newfront's co-founder and CTO, said that Claude correctly handled twelve of the company's twenty toughest test questions. Two conditions belong with the number: Newfront made no changes to its system for the test, and these were questions that had stumped other AI models.

**One month per year for HR.** Newfront's benefit assistant, a tool that answers employees' benefits questions, handles hundreds of thousands of inquiries annually. Because it takes on routine questions, HR teams recover a full month of productivity each year, according to the case study.

**60% lower document processing costs.** This figure comes from automating the processing of loss run documents, which are complex insurance documents that arrive in inconsistent PDF formats. The case study says that processing them now costs 60% less and that accuracy rates are higher.

**Minutes instead of days for contract review.** Newfront's contract review tool gives CFOs and legal teams insights about coverage gaps and suggested adjustments. The case study reports that reviews which took days are now completed in minutes, and that legal teams have eliminated the need for time-consuming calls and email chains.